To collect book titles, prices and ratings from a website using Claude Code, a user supplies two things on one line: the address of the site and a plain-English description of the data wanted. Written out, the request looks like this:

```
/scrape https://books.toscrape.com extract book titles, prices, and ratings
```

The order is command, URL, description. The `/scrape` command that begins the line comes from the Zyte Web Data plugin, whose marketplace listing offers this request as its usage example.